"What exactly should we build first?" replaces "Is this worth building?" as a founder's guiding question once the Idea stage ends. The primary role of AI moves along with the question: it had been a research partner, and it becomes a construction crew. Both changes mark the start of the MVP (minimum viable product) stage, which comes directly after the Idea stage in the sequence laid out by Anthropic's Founder's Playbook.